A piano-tuning business emails each customer a short care note after a visit, drafted by a Python script that calls `client.completions.create()` with `model="claude-2.1"`. The script fails with a 404, and the developer wonders whether to try an older release of the `anthropic` Python SDK or jump ahead to 1.x.

Neither move cures the 404. The `claude-2.x` and `claude-instant-*` models, which Text Completions code usually pins, are retired, and a request naming one gets a 404 from any SDK version. The model name has to change.

Going to 1.x adds a separate job, because that release removes `client.completions.create()` along with `HUMAN_PROMPT` and `AI_PROMPT`. The call becomes `client.messages.create()` with a model that is still served, such as `claude-opus-5-6`, and the old prompt should be validated against that model.